**New to AWS here. Which Bedrock runtime operation lets me try Claude's async compaction, and where does the beta string go?**

Use the InvokeModel API. On Amazon Bedrock (bedrock-runtime), background compaction is in beta, and InvokeModel is the API through which it is available. The feature, often called async compaction, runs a summary request while your conversation continues on its full history, and you swap the returned block in once it arrives.

The beta value is `compact-2026-09-04`. On `bedrock-runtime` you send it inside the request body, even though it is usually described as a beta header. Pick a model that this platform supports for the feature as well; Claude Opus 5.6 and Claude Sonnet 5.6 are two of them.